**Q: I tried to work out what goes in the URL for archiving a Claude memory store. Do I pass the store's name?**

Pass the ID, not the name. The Claude API's beta Archive a Memory Store endpoint has a single path parameter, `memory_store_id`. It is a string holding the ID of the store you want archived, and such IDs have the form `memstore_...`. A memory store, the workspace-scoped container that holds agent memories, also has a `name` field, but the path expects the ID:

```
POST /v1/memory_stores/{memory_store_id}/archive
```

Check the value carefully, because archiving cannot be reversed once the request goes through.